A managed services engineer looks after Zoom users in several client sub accounts. She is scripting onboarding and offboarding: adding new hires, changing their details and removing people who leave.

The classic OAuth scope (a named permission granted to an app) that matches this work is `user:master`, described as "View and manage sub account's user information". The Zoom plugin in Anthropic's knowledge-work-plugins repository lists its APIs in `classic-scopes.md`. They include creating, listing, getting, updating and deleting users, and updating a user's email, password, status and settings. The scope also covers "Get a user's token", "Revoke a user's SSO token", "Bulk update features for users" and "Switch a user's account". Her onboarding script can use "Create users" and "Update user settings", and the offboarding script can use "Update user status" or "Delete a user".